**Claude for Intune with Apple User Enrollment**

Apple User Enrollment changes how employees get Claude for Intune, the managed version of Claude for iOS. On iPhones and iPads enrolled this way, Intune can't install an app that was added as an "iOS store app". Company Portal instead displays "This device needs to be managed before you can install apps." Employees therefore install Claude for Intune from the App Store themselves, where it is listed as "Claude Intune".